**Q: Can someone give me a working curl command to archive a workspace on the Claude API? Not sure what payload to send.**

There is no payload. Archive Workspace, in the Claude API's beta organization API, is called with a POST that has no body, and the command declares this with `Content-Length: 0`. Set `WORKSPACE_ID` to the workspace's ID and `ANTHROPIC_API_KEY` to your key, then run:

```bash
curl https://api.anthropic.com/v1/organizations/workspaces/$WORKSPACE_ID/archive \
    -X POST \
    -H 'Content-Length: 0' \
    -H 'anthropic-version: 2026-10-21' \
    -H "Authorization: Bearer $ANTHROPIC_API_KEY"
```

The key travels as a bearer token in the `Authorization` header. On success, the API answers with HTTP 200 and the workspace's `BetaWorkspace` object.